**Q: I'm new to Vue 3 and want a Zoom video component. What do I import, and what state should it hold?**

The Zoom plugin for Claude (in anthropics/knowledge-work-plugins) shows a Composition API component, `components/VideoSession.vue`, written with `<script setup lang="ts">`. It imports `ZoomVideo`, `VideoClient`, `Stream` and `VideoQuality` from `@zoom/videosdk` and receives three string props through `defineProps`: `topic`, `signature` and `userName`. Five values are held in `ref()`s: the client, the media stream, an `isJoined` flag, the video container element and the participants list.

```vue
<script setup lang="ts">
import { ref, onMounted, onUnmounted } from 'vue';
import ZoomVideo, { VideoClient, Stream, VideoQuality } from '@zoom/videosdk';

const props = defineProps<{
  topic: string;
  signature: string;
  userName: string;
}>();

const client = ref<typeof VideoClient | null>(null);
const stream = ref<typeof Stream | null>(null);
const isJoined = ref(false);
const videoContainer = ref<HTMLDivElement | null>(null);
const participants = ref<any[]>([]);
</script>
```